**Signaling new content by printing a new path**

Suppose a tool edits a file nested inside a plugin's `skills/` folder, then prints the same directory as before with the same top-level entries. For one kind of Claude Code plugin the version stays the same, since it depends on the directory's real path and top-level entries and ignores the files within them. The way to announce fresh content is for the tool's command to output another path. This is how versioning works in link mode, set with `"mode": "link"` on a `command` plugin source in `marketplace.json` and refused on Windows.